Spend can continue on Claude Enterprise after a member has stopped paying attention to a piece of work. Agentic tasks, where Claude takes many steps on its own, go on drawing from the shared pool once started and left running, and scheduled tasks in Cowork run on their cadence unwatched. Because admins currently have no dedicated control for this, the remedy sits with members' usage habits: keep tasks scoped, aim them at the relevant files, and regularly prune unneeded scheduled tasks.